Every Monday, a consultant pastes the same background paragraph into a new Claude chat, because each conversation needs it. She wonders whether there is a more lasting way to steer Claude than repeating herself.

Anthropic's AI fluency research describes her options as the Description spectrum, the range of ways to shape what Claude gives you. The spectrum is organized by durability, meaning how long a feature affects your interactions with Claude.

At the basic end, shaping happens in the moment and affects one response: iterating, adding context, uploading a file. Her weekly paste sits here. At the advanced end, shaping happens in configuration and affects every response that follows, with less effort from the user. Examples are setting up a Project, writing a CLAUDE.md and scheduling a workflow. Since she works in Chat, moving up the spectrum means setting up a Project.